Closing feedback loops, speeding up verification, and replacing custom retrieval infrastructure were the three purposes that Anthropic reported seeing among teams building with its agent memory. It illustrated them with examples from Netflix, Rakuten, Wisedocs, and Ando. The feature those teams had been using was built-in memory for Claude Managed Agents.